# Group records in the Compliance API activity feed

The Compliance API endpoint `GET /v1/compliance/activities` returns a paginated list of activities, and each activity type is identified by its `type` value. Several types describe what happened to a group. RBAC stands for role-based access control, and SCIM provisioning is the other route by which a group can be updated. The four records below all identify their group through `group_id`, which holds the group's tagged ID.

**Updates.** A `group_updated` activity means that a group was updated. It is recorded whether an RBAC admin made the change or SCIM provisioning did.

**Views.** Looking at a group leaves a trace as well. The `group_viewed` activity records that a group was viewed, and its `group_id` points to the group that was looked at.

**Visibility changes.** An update to an RBAC group's visibility policy has a type of its own, `group_visibility_updated`. It can carry both sides of the change: `previous_policies` holds the policy as it stood before the update, and `policies` holds it afterward. Both arrays are optional, so a reader of the feed should be ready for either to be missing.

**Bulk revocation of skill shares.** When an RBAC group's skill shares in one organization are revoked in bulk, the feed records `group_skill_shares_revoked`. The name mentions only skills, but plugins are covered too. The optional `skill_ids` array lists the tagged IDs of the affected skills, and the optional `plugin_ids` array does the same for plugins. The number in `revoked_count` is the size of the two arrays combined, so three skills and two plugins give a `revoked_count` of 5.